An organization verified through one of Anthropic's verification programs pays no more in base price for a limited-availability model than for the matching Fable version, and gets the same 1M tokens of context and 128K of output. At $10 input / $50 output per million tokens, Claude Fable 5 and Fable 5.1 line up with Claude Mythos 5 and Mythos 5.1. At $8 / $40, Claude Fable 5.2 lines up with Claude Mythos 5.2.